**When a GovCloud model list lacks Claude Code's usual models**

After listing models for Amazon Bedrock in AWS GovCloud (US), check whether the Claude apps gateway's `models` block includes both Claude Code's default model and the Haiku model it uses for background tasks. If either is missing, a managed policy is required. Before adding it, be aware that the first policy on a gateway can switch off settings that come from other managed sources. The policy has sessions begin on a model it allows, and it names the `id` of every `models` entry under `availableModels`.